The key exists in Cloud KMS and its permissions are granted, yet Anthropic has never been told about it. That is where Dana stands with her subtitle-editing tool, which serves Claude to film distributors from Google Cloud.

For Enterprise Frontier Safeguards (EFS, in beta), the next move is registration through the Admin API. Signed in with an `ant` CLI admin token, since a Console Admin API key can't save keys, she calls the Python SDK:

```python
import anthropic

client = anthropic.Anthropic()

external_key = client.organization.external_keys.create(
    display_name="efs-google-cloud-us",
    provider_config={
        "type": "gcp",
        "key_name": "projects/KEY_PROJECT_ID/locations/LOCATION/keyRings/KEY_RING/cryptoKeys/KEY",
    },
)

print(external_key.id)
```

`provider_config` carries the type `"gcp"` and the key's full path as `key_name`. The printed `id` starts with `ekey_`. Dana saves it, because the data controls call that follows expects it in the `external_key_ids` map, listed under each region that the key serves.